Pausing an agent on a Kubernetes deployment of self-hosted Claude Managed Agents doesn't always restart the count of days for a session's `/workspace` files. The count goes back to zero on one condition: the dispatcher, which checks at 5-minute intervals, recorded the pause. Recording happens only while the retention setting has a value greater than `0`. That setting is `dispatcher.retentionDays`.